Code, a diagram, or an interactive tool made with Claude counts as an output of your work together. So does a design, a deck, or a living document, though those three types come with paid Claude plans. The shared name for all six kinds of output is artifacts, one of the features that Claude provides for organizing work along with Projects and Skills.